**Explaining a surprising score without another run**

When an eval of a Claude API application returns an unexpected score, the question is whether the model really behaved that way or the eval has a bug. Answering it without running the case again requires a stored record of what happened: messages, tool calls, tool results and errors for each trial of each case, along with what the grader received and returned. These records are called full per-case trajectories, and no other single habit does more to make an eval debuggable.